"Do I have to delete the old cap before writing a new one?" asks a developer at a construction firm. Her project-staffing tool changes a site manager's monthly Claude allowance whenever a project phase begins, and her draft looks up the existing limit, deletes it, then creates another.

Those extra steps are unnecessary. In the Spend Limits API for Claude Enterprise organizations, `POST /v1/organizations/spend_limits` is an upsert: it creates the limit when none exists and updates it when one does. The key is the `(scope, period)` pair, where the scope names the user and the period is the recurring window, with `monthly` the only supported value. Posting a limit for a user and period that already has one overwrites it in place.

The tool can send one POST per phase change, using an Enterprise Admin API key with the `write:spend_limits` scope.